**How an MCP event subscription ends in Claude Code**

An MCP event subscription, which lets Claude respond to events from a Model Context Protocol server (public beta, Claude Code v2.1.345 or later), ends in any of four ways:

- You ask Claude to stop it.
- You run `/tasks`, select the subscription, and press `x`.
- You exit Claude Code.
- You run `/clear`.

A separate limit pauses activity: after 20 responses without a message from you, Claude stops responding to events. Sending a message resumes it.